**Where the region, workspace, API key and project ID go in Claude Desktop configuration**

In Claude Desktop's JSON configuration, used in a local file or through Bootstrap, a region, a workspace, an API key and a project ID sit in the `inference` object:

```json
{"inference": {"region": "<string>", "workspace": "<string>", "credential": {"apiKey": "<string>"}, "projectId": "<string>"}}
```

Deployments through MDM (plist or registry) use separate string keys. For AWS, the workspace region is `inferenceAnthropicAwsRegion`, the workspace ID is `inferenceAnthropicAwsWorkspaceId`, and the AWS API key is `inferenceAnthropicAwsApiKey`. For Google Cloud, the project ID is `inferenceAnthropicGoogleCloudProjectId` and the Claude workspace ID is `inferenceAnthropicGoogleCloudWorkspaceId`. These keys first shipped on 2026-12-10 in v19.9903.0.